Over-engineering, in Sachin Malhotra's view, is a concept that is "starting to slightly fade away," or at least one whose bar is moving much higher. Writing on September 14, 2026 about scaling Anthropic's test impact analysis service, he argued that teams can now start to account for 10-20x the perceived scale in their v0 designs, meaning their initial versions. He attached one condition: the team's budget has to allow for it.